While drafting a speaker bio for a conference, an event organizer wants to know what a voice AI founder did between graduate school and starting his company. Anthropic's case study on Hume AI covers that stretch of Alan Cowen's career. His emotion research at Berkeley led to collaborations with the affective computing teams at Google and Facebook, where he advocated for integrating deeper emotional understanding into AI models. In his own words: "I was an early advocate within those organizations for building empathy into AI models." The organizer should describe these as collaborations that came before Hume AI, which Cowen founded in 2021, and attribute the "early advocate" description to Cowen himself.